A routine in Claude Tag is work that Claude does on a schedule in a channel. One on-call routine compares the alerting dashboard with its state at the last check. For anything new, Claude posts the same kind of investigation it gives a paging alert: what broke, why and a proposed fix. The routine posts only when something changed. With it, a problem that builds slowly and pages nobody is still investigated.